**Q: I assumed a Skill in Claude for Excel only runs if I call it by name. Do I have to trigger it manually every time?**

No, direct invocation is optional. In the Claude for M365 add-ins (Excel, PowerPoint, Word, and Outlook), Claude applies relevant Skills, which are reusable task recipes, automatically based on what you're doing.

When you want a particular Skill, you can still invoke it yourself: type `/` in the sidebar and select it from the list for the app you're in.

With a direct Claude account sign-in, the Skills you've enabled in your Claude settings are available. Through a third-party platform such as Amazon Bedrock or Google Cloud Vertex AI, those aren't, but built-in, admin-provided, and uploaded skills are.